**Showing a confirmation or short summary in a Claude chat**

Confirming that something happened, reporting a status, presenting a small set of data or a simple choice, giving a short summary that can optionally expand, or offering a quick action that moves the chat forward all call for a small, focused component placed right in the conversation. For an MCP App, an interactive UI displayed inside Claude, that component is the inline card.